A security scan that halts partway in Claude Code can be picked up again with `/claude-security continue the scan`. During that resumption Claude is instructed not to ask the user questions, not to create another report directory, and to produce a report only where its instructions explicitly say to. Should the renewed call itself fail or get stopped, the result counts as a fresh stop. These rules come from `continue-scan.md`, a job recipe in the claude-security skill of the Claude Security plugin, which is kept in anthropics/claude-plugins-official.